Transcripts, lists, and specially formatted material are poorly matched to the sentence chunking that the Claude API applies to PDF and plain text documents when citations are enabled. For that material, or whenever more granular citations are wanted, the best choice is a type that leaves the provided blocks as they are and cites them by block index starting at 0. That type is the custom content document.